Before a dependency classed as strong copyleft or license-unknown ships, or code containing it is released, an attorney has to evaluate it. Copyleft outcomes hinge on how software is deployed, how closely it is linked, which jurisdiction applies, and at times on questions courts have not tested, such as GPL-3.0's patent clause or AGPL's "interacts over a network." Reporting findings is the tool's job and deciding is the lawyer's, which is why Anthropic's `oss-review` skill in the claude-for-legal `ip-legal` plugin calls itself a first-pass classification.